A QA engineer on a Pro plan pressed the fix key on his usage screen and noticed that one suggestion took effect while another did nothing. In Claude Code v2.1.305 or later, the `f` shortcut in `/usage` treats these two recommendation rows differently:

```text
40%  Switch from max to high effort · /effort high
30%  Compact before you step away · run /compact
```

The first row finishes with an `/effort` command and has no `run` in front of it, so Claude Code executes that command itself when he presses `f`. The second finishes with `run` followed by a command, and `f` leaves it alone. To follow that suggestion, he types `/compact` at the Claude Code prompt himself. These recommendations show on Pro, Max, Ultra, Team, and Enterprise plans.